**Q: I've run data platforms for years, and my usual question before changing a table is what depends on it. Am I right that the Monte Carlo server for Claude covers lineage and downstream dashboards-type reporting?**

You're right. The Monte Carlo MCP server, which its Claude marketplace listing says gives Claude direct access to your data & AI observability platform, includes two tools in this area. getAssetLineage is the tool for lineage, meaning how data assets connect upstream and downstream. getDownstreamBiReports is the tool for downstream BI (business intelligence) reports. The listing also names "explore lineage" as one of the server's four stated activities, alongside querying alerts, creating monitors and evaluating AI agent performance.